**Avoiding immediate rejection of a local MCP server**

Immediate rejection from the Claude Connectors Directory follows when a local connector's privacy policy is absent or only partly supplied. A local MCP server reaches the directory as part of a plugin, because standalone MCP Bundle (MCPB) packages are no longer accepted. To pass, the author links to the policies over HTTPS, adds a section titled "Privacy Policy" to `README.md`, and, for `manifest_version` 0.2 and later, declares the array named `privacy_policies` in `manifest.json`.